**We have Claude Opus 5 in production. How long can we count on it being there?**

The earliest possible retirement date for Claude Opus 5 (`claude-opus-5`) is July 24, 2027. Anthropic words the commitment as "not sooner than" that day, so read it as a floor and not as a scheduled shutdown date. It falls exactly one year after the model's release on July 24, 2026. Until retirement, the model's status is Active (legacy), meaning it remains available although Claude Opus 5.6 is now the current Opus model. For planning, treat July 24, 2027 as the end of the guaranteed period and consider migrating to Claude Opus 5.6 before then.